Kwame leads an analytics team at a university library consortium. Before connecting Claude to the team's lakehouse, he wants an exact list of the tools on offer so that he can share it with his analysts.

The Dremio Cloud listing in the Claude marketplace gives that list. Dremio Cloud is built on Dremio's Model Context Protocol (MCP) server, which Dremio says lets AI agents securely access, query and reason over enterprise lakehouse data. The listing names seven tools:

- `GetFailedJobDetails`
- `BuildUsageReport`
- `GetRelevantMetrics`
- `RunSqlQuery`
- `GetSchemaOfTable`
- `GetTableOrViewLineage`
- `SemanticSearch`

Kwame copies the seven names into his note. Four begin with `Get`, and the remaining three are `BuildUsageReport`, `RunSqlQuery` and `SemanticSearch`. If the team decides to proceed, the same listing has an "Add to Claude" option.